# Help Desk Briefing: What Members Report When Inference Hooks Block Something

Your Claude Enterprise organization runs Inference hooks, so Anthropic asks an AI security server for an allow or deny verdict on governed requests. A request about tool calls is a tool call frame, and one about an upload is a file frame. Four kinds of ticket follow.

**"The answer began normally and then ended with an error."** A denied tool call frame explains this. The deny halts every tool call in the frame and ends the response with the error that a denied prompt produces, `deny_reason` included. Text that appeared before the first tool call stays, since it isn't taken back. An allow would have run the calls and let the response continue.

**"The explanation stops mid-sentence."** The member is reading `deny_reason`, the server's message to the end user. Anything past 500 characters is cut, and the deny still holds. A reason attached to an allow is ignored.

**"My upload was refused with no reason given."** File frames use the ordinary verdict body, but `deny_reason` might not reach the member there. Anthropic didn't store the denied file or hand that copy to Claude. If the member says that Claude still saw the contents, note that a deny might not stop text that the app reads itself and sends along with the message.

**"Security says the server refused it, but it went through."** Ask what the server returned. A deny is HTTP 200 with a JSON body whose `action` is `"deny"`. An error status, a body that can't be parsed, or an `action` other than `"allow"` or `"deny"` is a webhook failure. In that case the organization's failure handling setting determines whether the request is blocked or proceeds without inspection.